**Are resumption tokens portable across endpoints?**

*Quick architecture check. We want one retry worker that takes any paused Claude turn and sends it wherever capacity is free, batch or live. Safe?*

Not reliably. With Resumable Messages (beta, header `resumption-2026-10-08`), a turn can pause and return a token that lets a later request continue it. Continue that turn on the endpoint where it paused. A pause inside the Message Batches API gets resumed in a new batch, and a pause on `/v1/messages` gets resumed on `/v1/messages`. Crossing over in either direction might fail with `resumption_token_unusable`. Have your worker store the originating endpoint next to each token and route by that value instead of by free capacity.